**Q: A profile's Enterprise Frontier Safeguards status is `active`. I take it the customer is cleared for all of the program's features, including customer-owned storage?**

Program approval and feature approval are separate on a Claude API user profile. `programs.efs.status` is Anthropic's decision on the entity itself: `pending` while the decision is awaited, `active` once Anthropic has approved the entity for the program, and `rejected` once Anthropic has declined or has removed the entity from it. An `active` value does not mean that any one feature is approved. For customer-owned storage, read the `storage` key in `programs.efs.features`, which can be `inactive` in an approved profile:

```json
"efs": {
  "features": {"storage": {"status": "inactive"}},
  "status": "active"
}
```

Retrieve the profile, without a user-profiles beta header, to read these values.